Sean maintains a chatbot for a community theatre's box office and saves every reply to the chat history. Once, a reply came back with no content, and the following question was rejected.

The Anthropic Messages API rejects an empty assistant message, so a saved empty reply spoils the history that gets resent. The Model Context Protocol (MCP) client tutorial for TypeScript (TypeScript MCP SDK 2.0.0 or higher, model `claude-haiku-5-5`) guards against it. Its query loop handles `"refusal"` and `"max_tokens"` first. Any remaining `stop_reason` other than `"tool_use"`, the value that signals a tool request, ends the loop, and the reply is stored only when it has content:

```typescript
if (response.stop_reason !== "tool_use") {
  if (response.content.length > 0) {
    this.messages.push({ role: "assistant", content: response.content });
  }
  break;
}
```

`this.messages` is the stored conversation. The `break` runs whether or not the reply was kept.